The mabl MCP server's tool list in the Claude marketplace includes six editing tools, each prefixed with edit_mabl_:

```
edit_mabl_data_table
edit_mabl_environment
edit_mabl_flow_steps
edit_mabl_plan
edit_mabl_test_metadata
edit_mabl_test_steps
```

Two of them name tests, one for metadata and one for steps. The remaining four name a data table, an environment, flow steps and a plan.